The intake interview for `/regulatory-legal:matter-workspace new`, in the regulatory-legal plugin of Anthropic's claude-for-legal repository, collects seven items. It asks for the client, meaning the party represented or, if in-house, the internal business unit. It asks for the counterparty, of which there may be several. It then covers the matter type, the confidentiality level and the key facts in 2–5 sentences. The last two items are any matter-specific overrides to the practice playbook and the slugs, or short names, of related matters.